**Q: We authenticate through a Vertex gateway set in shell env vars. I remember background sessions in Claude Code failing every single request with that setup, so I've avoided them. Still broken?**

That was fixed in Claude Code v2.1.251. From that release, Claude Code forwarded a cloud provider gateway exported in the shell you dispatch from, such as `ANTHROPIC_VERTEX_BASE_URL` or `ANTHROPIC_BEDROCK_BASE_URL` together with its auth-bypass flag, to the background session's worker process. The forwarding happens under the same conditions as for `ANTHROPIC_BASE_URL`.

Your memory matches the older behavior. Before v2.1.251, a session backgrounded or dispatched from a shell authenticated only through such a gateway failed every request, because the endpoint and the flag were dropped from its environment. Agent view (`claude agents`), where you dispatch these sessions, is in research preview.